A link card is one of the three card types, alongside quiz and translation cards, that the Claude apps for iPhone and Android can use in an answer. It loads only the linked site's icon. Neither the page nor the page's image is loaded. Claude writes the card's title and its text, which is also how link cards work on the web.